When a Claude Enterprise organization wants skill usage totalled over a period instead of for one day, the Claude API can aggregate the whole range into one row per entity. This is called rollup mode. On the beta endpoint `GET /v1/organizations/analytics/skills` (Get Skill Usage, `read:analytics` scope), it is switched on by the `starting_date` query parameter. The first day is included in the range, is given in UTC as YYYY-MM-DD, and cannot precede 2026-01-01. Omit `date` from such a request, since only one of the two parameters is used.